# Comparison: new and changed command-line options in Claude Code 2.1.285

Anthropic's Claude Code is started with the `claude` command. Version 2.1.285 added or improved several ways to open sessions, configure plugins and control a tool.

| Goal | What to use | Result |
|---|---|---|
| Work in the desktop app | `claude --desktop` | The Claude desktop app opens on the current directory. |
| Take a session to the desktop app | `claude --desktop` with `--continue` or `--resume <id>` | The app opens on that session. |
| Open a background session | `/resume` or `claude --resume` | The session opens, where it was refused before. |
| Send a background session a prompt | `claude --resume <id> "prompt"` | The prompt becomes the session's next turn. |
| See a plugin's options | `claude plugin configure <plugin>` | The options appear, with the unset ones identified. |
| Save plugin values | The same command with `--values-stdin` | New values are read from stdin and saved. |
| Turn off WebFetch | `CLAUDE_CODE_DISABLE_WEB_FETCH` | The WebFetch tool is off. |

The plugin commands have a counterpart at install time. `claude plugin install --config` takes `<server>.<key>=<value>`, which sets the own settings of an MCP server bundled as a `.mcpb` file, so the server starts without anyone visiting `/plugin` → Configure.

WebFetch can also be missing for a reason unrelated to the environment variable. If the organization policy couldn't be loaded at startup, the tool is withheld until the policy loads. That rule covers Team and Enterprise sessions, along with any session whose sign-in plan Claude Code can't determine.